`inference_data_privacy` is a nested attribute of each Workspace in the Anthropic Terraform provider's `anthropic_beta_workspaces` data source. It describes where the Workspace's retained inference data and transcript copies go, and whether Anthropic's human review applies. Terraform reads it only if `efs-2026-10-01` is in `betas`, the list of values for the `anthropic-beta` header. The attribute includes `safeguards_storage` even if the organization doesn't have External Storage enabled. Each of the other nested attributes has a value only if the corresponding feature is enabled.

```hcl
betas = ["efs-2026-10-01"]
```